Nothing showed up in the collector. Viktor, a DevOps engineer, had added the company's telemetry export variables to the repository's `.claude/settings.json`, expecting every clone to start sending data from Claude Code.

The location was the problem. Claude Code ignores the OpenTelemetry exporter variables in a repository's settings files, apart from some values that turn telemetry off. Committing them alongside the team's permissions and hooks therefore doesn't set up exporting.

Viktor has two places where the variables do belong. For an organization, they go in managed settings, such as a `managed-settings.json` file. Otherwise they go in each person's `~/.claude/settings.json`, the personal file that applies to every project that person opens. Since he wants the whole company covered, he removes the variables from the repository and sets them in managed settings.